**Grader-only storage**

Grader-only storage means that an eval's ground truth, its reference answers, rubrics or expected outputs, lives in the grader and nowhere the model under test can reach. For a Claude-powered app being hill-climbed against that eval, four routes have to be closed: the system prompt, any tool result the model can read, any file its code-execution or bash tool can open, and any fixture its container mounts.